The config and TLS files that a developer writes on the host have to be visible inside the proxy container of a Claude Platform MCP tunnel (research preview). The quickstart's compose file does this with two volumes, each marked `:ro` for read-only:

```yaml
volumes:
  - ./config/mcp-proxy.yaml:/etc/mcp-gateway/config.yaml:ro
  - ./data:/data:ro
```

Both belong to a service built on the image `us-docker.pkg.dev/anthropic-public-registry/images/mcp-proxy`, referenced with an `@sha256:` digest. That service is named `mcp-proxy`.